**Code review: syncing Enterprise Frontier Safeguards standing from Claude API user profiles**

The Python function below fills a dashboard from beta `BetaUserProfile` objects. `listed_profiles` is parsed JSON from a list of user profiles, and `cache` is the team's own store.

```python
def sync(listed_profiles, cache):
    for p in listed_profiles:
        if cache[p["id"]]["updated_at"] == p["updated_at"]:
            continue
        efs = p["programs"]["efs"]
        cache[p["id"]]["cmek"] = efs is not None and efs["status"] == "active"
```

**The input cannot answer the question.** A list of user profiles does not report Enterprise Frontier Safeguards: `programs.efs` reads `null` there for every profile, so this code records `False` for everyone. Retrieve each profile. On a retrieved profile, `efs` is `null` unless the platform's attestation for the program is in place or the entity has applied to the program.

**The status is not a feature approval.** `efs.status` is Anthropic's decision on the entity: `pending` while awaited, `active` once approved for the program, `rejected` once declined or removed. An `active` entity may still lack any particular feature, so look up `cmek` in `efs["features"]`.

**Feature keys need care.** The keys are `data_retention_exemption` (use of models that normally require data retention, without the data being retained), `cmek` (customer-managed encryption keys) and `storage` (customer-owned storage). Each feature that the caller's organization may read has a key whether or not it is approved, so a key's presence is not approval. A missing key does not mean inactive either; show it as unknown. Ignore unrecognized keys, since Anthropic may add features.

**The `updated_at` shortcut can skip changes.** This RFC 3339 last-modified time normally updates shortly after an approval is given or withdrawn, but other changes to statuses that Anthropic reports do not always update it. Remove the `continue` and read the status.